A desktop support manager at a consulting firm has to get the same Model Context Protocol (MCP) servers working in several different client applications, with separate settings for each subsidiary. Her team keeps a spreadsheet of hand-edited setups and dreads each new wave of the rollout.

The MCP Enterprise Interest Group discusses this under configuration portability and deployment. The scope covers three things: the challenges of deploying MCP servers across heterogeneous client environments, multi-tenant configuration patterns, and enterprise-scale rollout practices. Her mix of client applications is the first, her per-subsidiary settings are the second, and her staged rollout is the third.

The group is not a support desk or an onboarding channel for MCP. It wants her experience as evidence of protocol-level gaps, which it turns into problem statements and recommendations for the relevant Working Groups.